**Where context editing sits next to compaction**

Context editing, a beta feature of the Claude API, is meant for specific scenarios rather than as the default answer to long conversations. It suits cases where a developer needs fine-grained say over exactly which content gets cleared, such as old tool results or earlier thinking blocks. For most long-running conversations, the primary context management strategy is server-side compaction instead. Context editing is the choice when that finer control over cleared content is what the application needs.